### A clean run that still wrote a short file

Consider a Python agent on the Claude API whose `write_file` tool has `eager_input_streaming` enabled. The stream ends without an exception, the tool runs, and the file on disk is shorter than intended. This outcome is consistent with how the SDK parses streamed input. A cut-off input turns into a partial object, and badly formed JSON may be trimmed with no warning. The one situation that interrupts the stream is tool-input JSON that is entirely unparseable, and that is what `ValueError` reports. Checking for a `max_tokens` stop reason and validating the input catch the quieter cases.